An operations manager wrote a hook, a rule that runs around Claude's tool calls, that allows every call to her team's ticketing MCP server. She uses Cowork cloud sessions in auto mode. Lately some ticket updates trigger a permission prompt, although her hook still returns an allow, and she suspects that the hook broke.

The hook is working, but its allow no longer settles the matter there. Claude Code 2.1.314, released October 30, 2026, changed auto mode in Cowork cloud sessions so that a hook's allow of an MCP tool call counts as no answer. The decision then falls to auto mode's classifier or to a permission prompt.

She should not rely on the hook to pre-approve MCP tool calls in these sessions, and should expect to answer a prompt when one appears. The change was reported for MCP tool calls under auto mode in Cowork cloud sessions.